Late on a Friday, a hospital volunteer coordinator who codes on the side asks Claude to help fix a Slack bot that has stopped answering. She worries it will patch the code with parameter names that sound right but don't exist.

The CLAUDE.md project file of the Slack × Claude Managed Agents quickstart (in anthropics/claude-quickstarts) addresses this directly. When a user asks to set up the bridge, get it working or debug it, Claude's first instruction is to invoke the `/claude-api` skill. That skill loads the full Managed Agents API reference: agents, sessions, environments, events, webhooks, outcomes, multiagent, vaults and memory stores. Claude is told to use it as the source of truth for any SDK call it writes or edits, with the plain rule "Don't guess field names." Exact shapes come from the skill's `shared/managed-agents-*.md` docs.